`fields_missing`, the list of mandated fields a supplier did not supply, is described by the claude-for-manufacturing plugin's supplier-bid contract as "the reason this contract exists." A buyer reading three bids sees three prices, the contract explains, but cannot see that one of them never stated a lead time, a minimum order or whether it accepts the right of access. The list is computed at ingest by checking every mandated field, not by noticing what stands out.